**Filtering costs to one workspace**

*New to the Claude Console. How do I see just one workspace's bill for a given month?*

Go to the Cost page at platform.claude.com/cost and make three choices:

1. Choose the Workspace, or select "All Workspaces".
2. Choose the model, or select "All Models".
3. Select the month.

The chart, the token cost, and the tool use costs then update to reflect those selections. For your case, pick the Workspace you care about, use "All Models" to capture everything it spent, and select the month. To see the whole picture again, switch back to "All Workspaces". You'll need the Developer, Billing, or Admin role to open the page.